**I spend most of my day in Claude and hate switching tabs. If I hook up Lusha, do I still have to go elsewhere to see contact details?**

According to Lusha's listing in the Claude marketplace, you don't have to leave the chat. The listing says that connecting Lusha to Claude gives you access to verified B2B (business-to-business) data, contact data and company data from within the conversation. Lusha is a B2B database and sales intelligence platform, and the plugin brings its data to where you are already working. A request like "get me the contact info for [person]" is one example that the listing gives of what you can type to Claude once Lusha is connected.